**I'm about to deploy the Sentry autofix quickstart for real. Since Sentry has to reach it, I assume I should move `HOST` off localhost and publish the whole server?**

No. The README of the Sentry autofix quickstart for Claude Managed Agents advises exposing only `/webhooks/sentry` through your tunnel or proxy. It also says to keep `HOST` on `127.0.0.1` unless you put auth in front of the rest of the routes.

The reason is `GET /`, which lists the fixes the process has started, with the agent's summary of each, and has no auth. The webhook route does check a signature on incoming deliveries. A tunnel or proxy that forwards just that one path lets Sentry's webhooks through while the unauthenticated listing stays on loopback.